An agent framework used to build legal-research assistants has a new rescue step. When the Claude API rejects a request on the prefix check, the framework removes the affected thinking, resends and returns the answer. The maintainer asks whether the app developer needs to hear about it.

The developer does. The prefix check applies to Claude models with preserved thinking, such as Claude Sonnet 5.6: a change to the system prompt, tools or an earlier message can make later thinking invalid and bring a 400 error. Rescuing one request does not repair the conversation that the caller stores, because that history still holds the change.

A gateway, proxy or library that recovers for a caller should report it. The maintainer picks the channel, for example a logged warning or a flag on the framework's own result, stating that a prefix-check failure occurred and was handled.